A news aggregator summarizes articles with Claude on Amazon Bedrock and plans a move to Claude Platform on AWS, where Anthropic operates the stack. The tech lead has estimated one hour: "It's still AWS, so we swap a URL."

One part does carry over. SigV4, the AWS request-signing method, remains supported. The rest of the integration needs a review across these items:

- signing context
- base URL
- API format
- model IDs
- SDK client and package
- streaming format
- request headers
- region availability

How much changes depends on the starting point. Code on `bedrock-mantle` already sends Messages API bodies and streams with SSE. Code on `bedrock-runtime` uses InvokeModel or Converse with AWS EventStream, so its request shapes, response shapes and stream handling change as well. The lead should first identify which of the two Bedrock integrations the aggregator uses, then estimate each item.